Gabriel, an IT administrator for a school district, has a Terraform configuration that only looks up existing Anthropic objects under their beta type names. A colleague showed him the longer procedure for taking a managed resource out of beta, and he wonders whether his read-only lookups need all of it.

They need less. In the Anthropic Terraform provider, moving a data source out of beta takes two edits: change its type to the one without `beta_`, and remove `betas`.

The longer procedure his colleague described is for `resource` blocks. Telemetry destinations, skills, RBAC groups, and RBAC group members can switch types there, and keeping the resource takes Terraform 1.8 or later and a `moved` block. For his data sources, Gabriel renames the type and deletes the `betas` argument.